When a business uses Anthropic's Commercial Services and Anthropic processes personal data on that business's behalf, the business is the controller and Anthropic is the data processor. A person whose data is handled in this arrangement should look to the business's policies for information about its treatment. The document that does not apply in this situation is Anthropic's Privacy Policy.